**How often does a customer have to approve?**

Once. A customer who agrees to pay for the Claude API requests that a product makes for them approves the product's OAuth app one time. That approval ties their Claude organization to a user profile, the developer's record of that customer. Afterward the product's back end sends the requests as the developer's operator service account, and naming the user profile is what puts the charge on the customer. This approve-once arrangement is Linked billing, a beta feature of the Claude API.